**Q: If I understand the Email Agent Demo right, I put a TypeScript file in a folder and the app picks it up by itself. Is that correct?**

Yes, provided the listener is enabled and has the expected shape. In Anthropic's Email Agent Demo, listeners are TypeScript files in `agent/custom_scripts/listeners/`, and the system automatically loads enabled listeners and executes them when matching events occur.

Each file does three things. It exports a `config` object that defines the event type and metadata. It exports a `handler` function that filters and processes events. And it performs actions, such as notifying, archiving or starring, through `ListenerContext` methods. The demo's listener-creator skill writes files in this form, and its template sets `enabled: true` so that a new listener starts enabled.